**Q: Could someone show me a complete, realistic Claude Code link with a repo and a prompt, and explain what I'd see on clicking it?**

This deep link, a `claude-cli://` URL that launches Claude Code, targets a repository called `acme/payments` with a two-line diagnostic prompt:

```text
claude-cli://open?repo=acme/payments&q=Investigate%20the%20failed%20deploy%20of%20payments-api.%0ACheck%20recent%20commits%20to%20main%20and%20the%20last%20successful%20build.
```

Clicking it opens a new terminal window, starts Claude Code in your local clone of `acme/payments`, and fills the prompt box with the decoded text, where `%0A` has become the line break:

```text
Investigate the failed deploy of payments-api.
Check recent commits to main and the last successful build.
```

You can edit that text before pressing Enter to send it. For your own link, replace `acme/payments` with your repository's `owner/name` slug. If Claude Code has seen no matching clone, the session opens in your home directory.